**Getting a document into a conversation with Claude**

Someone who wants Claude to work from a file, such as a written procedure to be turned into a flowchart, first has to upload it to the chat. Dragging the file and dropping it into the chat box area does this. A person who prefers to browse for the file can instead click the (+) button, which sits in the chat bar.